**Q: A partner's MCP server has delete and update tools next to the lookup tool we want. Can Claude be limited to the lookup without the partner changing anything?**

Yes, through two optional fields on the `mcp_toolset` entry of your MCP connector request (beta, Messages API, flag `mcp-client-2025-11-20`). `default_config` sets defaults for all of the server's tools, and `configs` holds overrides for individual tools, keyed by tool name. Setting `default_config` to `{"enabled": false}` gives allowlist mode, in which tools are off by default and you override the ones you want.

```json
{
  "type": "mcp_toolset",
  "mcp_server_name": "partner",
  "default_config": {"enabled": false},
  "configs": {"lookup_order": {"enabled": true}}
}
```

This entry goes in `tools`, and `partner` must match a `name` in `mcp_servers`. Here `lookup_order` stands for the partner's actual tool name.